**`COMPOSE_FILE` as a per-command prefix**

`COMPOSE_FILE=docker-compose.yml:docker-compose.oidc.yml` applies to `docker compose` commands from the point where you try the console on a self-hosted Claude Managed Agents server. That console runs on your own server, and sessions can be opened in it. In a shell that doesn't keep variables between commands, write the assignment in front of each Compose command from then on:

```bash
COMPOSE_FILE=docker-compose.yml:docker-compose.oidc.yml docker compose logs -f cma-server
```

An agent handling the setup tries the console only if the person asks for it.